In a product-review summarizer for online shoe stores, the wrapper code attaches the application's approved identifier to the first call of each job and drops it from the follow-up calls. The developer treated it like a login that happens once.

That isn't how Claude Platform expects it. The identifier is the ID of the user profile that covers the whole application for Enterprise Frontier Safeguards (EFS), the arrangement for a platform that answers No to the question about its end users and holds the key and bucket. The ID belongs on every request, in this header:

```
anthropic-user-profile-id: <user profile ID>
```

The route matters as well as the header: those requests go through the workspace that has EFS on. The fix is to set the header where all calls are built, follow-ups included, and to confirm which workspace they use.